`inference.gateway.url` (environment variable `CMA_INFERENCE__GATEWAY__URL`) holds the URL to which a self-hosted Claude Managed Agents server sends model calls when `inference.provider` is `gateway`. It is required and has no default. If `inference.gateway.format` is `bedrock-invoke` or `vertex-raw-predict`, the placeholder `{model}` marks the position of the model ID. The `vertex-raw-predict` format adds a rule: the URL must end in `/{model}:rawPredict`.

```yaml
inference:
  provider: gateway
  gateway:
    format: vertex-raw-predict
    url: "https://gateway.example.com/{model}:rawPredict"
```

The hostname in this fragment is a stand-in.